**I just hit submit on my remote MCP server for Claude's Connectors Directory. Does a human have to sign off before anything happens?**

Usually not. Once you submit a connector (a remote MCP server or an MCP App) through the developer portal at claude.ai/directory/manage, Anthropic runs an automatic scan for policy compliance. The default outcome is approval as a Community connector.

Two things to keep in mind. Some submissions are also reviewed by a person, so the automatic scan isn't always the only check. And approval doesn't put you in the directory by itself: an approved connector is listed after someone selects **Publish** on its page in the portal. Community is also a different label from **Verified**, which a Community listing can later move to.